**Operating Claude on the Google-managed offering: who controls what**

Claude Models on Google Cloud (Google managed) places most operational matters with Google Cloud. Rate limits and quotas are managed there, and a quota increase is requested by following Google Cloud's quota page for Anthropic Claude models. Google Cloud also governs data handling and sends the invoice. Prices appear on its Generative AI pricing page and vary with the endpoint type, which is global, multi-region, or regional.

Several Claude API endpoints are not part of this offering. The Admin API, the Compliance API, and the Usage and Cost API are unsupported, so a dashboard built on them can't be carried over. The Models API and the Message Batches API are unsupported too.

For a record of traffic, an operator turns on Agent Platform's request-response logging service, which logs prompts and completions without giving Google or Anthropic access to that content. Anthropic's recommendation is to hold on to 30 days of logs at minimum, counting back from the present, so that activity can be understood and possible misuse investigated. Logging is independent of data sharing, the setting that Claude Opus 5.6 needs unless the project is approved for zero data retention. An operator who edits logging with a `setPublisherModelConfig` request sets `updateMask` to `loggingConfig` so that data sharing remains on.

Request size has two ceilings. The context window is 1M tokens for Claude 4.6 and later models and for Claude Mythos Preview, and 200k tokens for the remaining Claude models. The payload limit, set by Agent Platform, is 30 MB, and large documents or numerous images can meet it first.